The Console's **Rotate token** button, found on a tunnel's detail page, is how you rotate the token of a Claude Platform MCP tunnel (research preview) that has no programmatic access. One click makes the current token invalid immediately. On every Docker Compose host, update `TUNNEL_TOKEN` and restart the cloudflared container:

```bash
docker compose up -d cloudflared
```

Do this promptly. Until it is done, a host whose cloudflared restarts through a crash or reboot cannot reconnect.